An IP allowlist entry is required for every Claude Enterprise MCP tunnel install that uses a connect token, because the organization's allowlist covers connect tokens. The token of a research preview tunnel is different: the allowlist places no limit on where it works. Checking the allowlist is therefore one of the points to cover before migrating from the research preview.